`/regulatory-legal:matter-workspace close <slug>` archives a matter in the regulatory-legal plugin of the anthropics/claude-for-legal repository. Claude is told to confirm that `matters/<slug>/` exists, append a "Closed" entry with today's date to `matters/<slug>/history.md`, and then move the folder to `matters/_archived/<slug>/`. One further step is conditional: if the matter being closed was the active one, the `Active matter:` line in the practice-level CLAUDE.md is set to `none — practice-level context only`.

```
/regulatory-legal:matter-workspace close zenith-renewal
```